Shell commands can be blocked in a Claude Code cloud session when a plugin's hook uses `../` to reach outside the plugin's own folder, because such a hook fails there. The caveat accompanies a capability added in version 2.1.335, in which cloud sessions load the plugins and mods that a repository keeps in `.claude/skills`.